**Do I need extra logging to find the request ID behind a failed Terraform run?**

*A colleague told me to include a request ID in my bug report, and I assumed I'd have to replay the call by hand to get one.*

No replay is needed, because the ID is already in the error. When the API returns an error, the Anthropic Terraform provider (beta) reports four details: the error's message, its type, the endpoint and the request ID. Scroll back through the output of the failed run and copy the ID from there. To report the problem, open an issue in the provider's GitHub repository, `anthropics/terraform-provider-anthropic`, at https://github.com/anthropics/terraform-provider-anthropic/issues, and include the request ID in the issue.